`/v1/tunnels` on the Claude API supersedes the deprecated Admin API endpoint `POST /v1/organizations/tunnels/{tunnel_id}/certificates`, which registers a CA certificate for an MCP tunnel. New integrations should call `/v1/tunnels` and supply two things: the beta header shown below and a WIF token that carries the `workspace:manage_tunnels` scope. The older Admin API endpoint will be removed after a migration window.

```
anthropic-beta: mcp-tunnels-2026-06-22
```